A team whose role relies on 25 Skills cannot include them all in one Claude API request. It can merge some narrow Skills into broader ones to lower the count, or it can sort requests by task type and send each type with its own Skill set. Both options work around the same limit: a maximum of 20 Agent Skills for each API request.